An e-learning company's dashboard shows a "depth" label beside each Claude feature. For Messages API requests that leave the setting blank, a developer has hard-coded the label to read "high". A reviewer suspects it is wrong for some rows.

The reviewer is right. The setting is effort, which governs how many tokens Claude spends on a response, and a request with no `output_config.effort` value gets the model's default. Four models default to `medium` in the Messages API:

- Claude Opus 5.6
- Claude Opus 5.5
- Claude Sonnet 5.6
- Claude Haiku 5.5

All other models that support effort default to `high`. The dashboard logic is therefore a short exception list: show "medium" for those four, and "high" for any other effort-capable model, such as Claude Fable 5.2 or Claude Opus 5.